Months ago, a comic-book cataloging service uploaded its price guides to Claude Platform, built custom skills for grading covers, and started running overnight batches. Its checklist for moving to a Google Cloud project mentions only code.

The checklist needs a section on stored resources. Moving to Claude Models on Google Cloud (Anthropic managed), the Claude API run by Anthropic and reached through a Google Cloud project, means cutting over to a new Anthropic organization. Four kinds of resources stay in the existing organization: files, skills, batches, and Claude Managed Agents resources.

For the catalog, that covers the price guides, the grading skills, and the overnight batches. The team lists each one and decides how the workload that depends on it will be handled after the move. Since both organizations can serve traffic in parallel, a workload can remain on the old one while that plan is made.